A backend developer at a travel company keeps getting suggestions from her team's coding assistant that call a function her colleagues renamed a while ago. Nothing in the suggestion warns her that it is outdated, and she wants to understand why.

Anthropic's May 2026 article on Claude Code in large codebases describes this failure in RAG-powered AI coding tools. Such tools embed the entire codebase and retrieve relevant chunks at query time. According to Anthropic, they can fail at large scale because embedding pipelines can't keep up with active engineering teams. When a developer queries the index, it reflects the code as it existed weeks, days or even hours earlier. Retrieval then returns a function the team renamed two weeks ago, or references a module deleted in the last sprint, with no indication that either is out of date. Claude Code works from the live codebase instead.